**Q: In Anthropic's Python SDK, do I hand the refusal middleware a plain list of model name strings?**

Write each fallback as a dict with a `model` key instead. The class is `BetaRefusalFallbackMiddleware`, which implements client-side fallback, the beta feature that retries a refused request on another model. Import it from `anthropic` and pass it in the client's `middleware` list:

```python
from anthropic import Anthropic, BetaRefusalFallbackMiddleware

client = Anthropic(
    middleware=[BetaRefusalFallbackMiddleware([{"model": "claude-opus-4-8"}])],
)
```

That list holds the models to turn to after a refusal. The model that gets the first attempt is set somewhere else: it is whichever one the request names, such as `model="claude-opus-5-5"` in a `client.beta.messages.create` call.